**`BesidePrompt` example: busy or idle with a tool-call count**

`BesidePrompt`, the spot beside the Claude Code prompt, can hold a live status drawn by a mod (v2.1.331 or later, with fullscreen rendering in the terminal). In this JavaScript, the `tool.call` hook counts calls and requests a redraw. The `ui.render` hook shows `busy` or `idle` from `e.props.isWorking`, and passes the event on when the text is too wide.

```javascript
let calls = 0

on('tool.call', async ($, e, next) => {
  calls += 1
  $.ui.invalidate('ui.render')
  return next(e)
})

on('ui.render', { component: 'BesidePrompt' }, async ($, e, next) => {
  const { Text } = $.ui.resolve(e)
  const status = (e.props.isWorking ? 'busy ' : 'idle ') + calls
  if (status.length > e.props.maxColumns) return next(e)
  return Text({ children: [status] })
})
```